**Q: Typing the `api_keys` entries from the Compliance API's effective organization settings. I have the timestamps down as Unix integers and the active flag as a status string. Correct?**

Both need changing. In the `api_keys` entries returned by `GET /v1/compliance/organizations/{organization_id}/settings`, `created_at` and `expires_at` are date-time strings such as `"2019-12-27T18:11:19.117Z"`, and `is_active` is a boolean. These three fields of an entry look like this:

```json
{
  "created_at": "2019-12-27T18:11:19.117Z",
  "is_active": true,
  "expires_at": "2019-12-27T18:11:19.117Z"
}
```

Parse the two timestamps from strings and read `is_active` as true or false. Each entry describes one Compliance API key configured for the organization hierarchy, and `created_at` records when that key was created. While you are setting types, note that `created_by_id` is a string or null.